**Q:** I maintain a deployment bot written in Go. My plan was to look at each tool Claude asks for in the code around `BetaToolRunner` and veto the risky ones before they execute. Where is the hook for that?

**A:** The code around the runner has no veto point. `BetaToolRunner`, the beta tool use loop in the Go SDK's `toolrunner` package for the Claude API, always executes the tools Claude requests. It also appends the assistant message and the tool results to the conversation on its own, so your surrounding loop cannot deny a call. Move the veto into the tool's handler, the function you pass to `toolrunner.NewBetaToolFromJSONSchema`. Check approval there before doing the work and return an error to refuse. Handlers for one turn run concurrently, so that check has to be safe to call in parallel.